Polar Analytics is a plugin listed in the Claude marketplace. It gathers a commerce brand's data into one place and connects that data to Claude. The listing's tagline reads "Bring all your data in one place & connect it to Claude," and Polar, the company behind the plugin, describes itself as "the trusted data layer for commerce brands." That description is Polar's own wording.